**Q: I came across something called nCino Mortgage Admin MCP. What is it, and who is supposed to use it?**

nCino Mortgage Admin MCP is a plugin listed in the Claude marketplace on claude.com under the tagline "Manage nCino Mortgage users with Claude." Its purpose is to let you manage nCino Mortgage users and the org structure directly from Claude. The intended audience is administrators, meaning the people who handle accounts and organizational setup in nCino Mortgage. MCP in the name stands for Model Context Protocol, the open protocol that the listing says the plugin is built on.